**Cache misses and a failed prefix check after renaming a tool**

Losing cached content from mid-conversation onward, or seeing later thinking blocks fail the prefix check, can trace back to a wait tool repair. Both are effects of altering a `system` message that was already sent to the Claude Messages API. A message thread adds a step, since the corrected conversation must be replayed through a new create request. The repair that carries these effects is renaming or removing a custom `wait` tool that a `tool_addition` block defined in place of the async wait tool.